**Briefing: artifacts for meetings and events on the Claude Code team**

Kevin Martin's claude.com article of December 16, 2026, "How the Claude Code team uses Artifacts," covers how the team tells short-lived artifacts from lasting ones and keeps the lasting ones current. An artifact is anything Claude makes for you. Three of the article's short-lived, or ephemeral, examples are tied to gatherings of people.

**Before a meeting.** In October the team asked Claude for a meeting brief to prepare for the first phase of a project. As of the article, it had gone unopened since that meeting. The "Project Tracker" created and shared on the same day had a different fate. It held the team's goals, milestones, owners, and rules, and the team went on updating and referencing it as a living source of truth.

**During a call.** When the team joins a call with Claude in Claude Meetings (beta), it asks Claude to start a whiteboard. The board visualizes the discussion and tracks the group's collective thoughts. Often it becomes raw input for another working session, and the team discards it once it has been processed.

**At an event.** Also in October, the team hosted some members of the Claude Code community at its office. The aim was to hear directly from users about how they were using Claude Code and how the product could improve. As guests gave feedback, the team had Claude add it to a single artifact that served as a temporary catch-all. By the end of the night everything sat in one place, organized by category, so the team could identify common themes and start acting on them.